Priya leads a team of four backend developers who will soon build on the Claude API. She wants them to study something structured, with checks along the way and a visible marker at the end, instead of the list of bookmarked blog posts that she has been passing around.

The Claude Academy course "Building with the Claude API", at academy.claude.com, fits that goal. It contains eight quizzes. Seven of them close a module: accessing Claude with the API, prompt evaluation, prompt engineering techniques, tool use with Claude, features of Claude, the Model Context Protocol, and agents and workflows. The eighth is the Final Assessment, which ends the course and is followed by a completion badge. Priya can ask each developer to work through the lessons, take the module quizzes as they come up, and finish with the Final Assessment and the badge.